**I'm new to managing spend limits with the Claude API. When I approve someone's increase request, do I have to say whether the new limit is per day or per month? What if I skip that?**

You can skip it. The `period` body parameter of the Approve Spend Limit Increase Request endpoint (`POST /v1/organizations/spend_limit_increase_requests/{spend_limit_increase_request_id}/approve`) is optional. The period is the window over which a limit resets, and the parameter takes `"daily"`, `"weekly"` or `"monthly"`, or null. Left out, it defaults to the period the member was blocked on. For example, approving a member who was stopped by a weekly limit writes a new weekly limit. To choose the window yourself, name it:

```json
{
  "amount": "50000",
  "period": "weekly"
}
```